**How do I actually point Claude at a particular user session in Subtext?**

You give the agent a Subtext session link. Subtext is the agent-oriented session replay plugin in the Claude marketplace, and its listing says the link can come from wherever your agent already looks. The examples it names are a Sentry issue, a Linear ticket, a support thread and a PR (pull request). If a bug report in Linear carries a Subtext link, for instance, you hand that link to the agent, and it opens the real production session behind the link and starts investigating from there.